Pacific Community Ventures (PCV) is a community development financial institution, or CDFI, based in the Bay Area. It is a mission-driven lender: it backs small business owners whom traditional banks have overlooked, with the aim of creating good jobs. Alongside its lending, PCV carries out research and data work, and that work reaches nationally.